Hitting a usage limit in the desktop app's Code tab leads to a pause, with work continuing once the limit resets, under a change made in Claude Code 2.1.323. That release also dealt with prompts that an app flags as not typed: these stopped being passed to agents as though the user had asked for them. Both changes apply to the Claude Code feature called workflows.